Formatting data for any model is explained in `data_preparation.md`, installation, GPU and version info in `environment_setup.md`, and common problems in `troubleshooting.md`. For a specific analysis, batch correction with scVI/scANVI leads to `scrna_integration.md`, scANVI reference mapping to `label_transfer.md`, query-to-reference mapping to `scarches_mapping.md`, and DestVI spatial analysis to `spatial_deconvolution.md`. Five more files carry their model in the name: `atac_peakvi.md`, `citeseq_totalvi.md`, `multiome_multivi.md`, `batch_correction_sysvi.md` and `rna_velocity_velovi.md`. All of these sit in `references/` within the scvi-tools skill of Anthropic's Bio-Research plugin.